**Reaching a host that the access level doesn't allow**

A Claude Code cloud session may successfully call an API host that its environment's network access level wouldn't permit by itself. This happens when the host is listed on a stored API key for that environment. The extra reach doesn't extend to the hosts excluded from ever receiving such keys, and where the unified HIPAA configuration is applied, it depends on an Owner allowing the host beforehand. The feature that grants this access is the environment's network secret.